**Token counting with async tools**

Token counting on the Claude API supports async tools (tools whose calls can keep running and accept results later) by the same rules as a Messages request. A count includes these items:

- The wait tool, which Claude calls to wait on running calls
- The text that the API adds to results
- Any call that Claude still receives after a compaction summary